When the Minecraft server in the Agent Battle workshop will not start, `/tmp/mc-server.log` is the file to read. A leftover Java process occupying port 25565 shows up there as `Address already in use`, while an outdated Java shows up as `Unsupported class file` and calls for version 17 or later. If no Java exists at all, the remedy is OpenJDK 21: `sudo apt install openjdk-21-jdk` on Linux, or on macOS `brew install openjdk@21` followed by symlinking its `openjdk.jdk` into `/Library/Java/JavaVirtualMachines/`. The `/cwc-setup` playbook in anthropics/cwc-workshops lists that last case as `java not found`.